A technical writer, Oren, asked Terraform for the text of a stored glossary and got `null` back. He also wants to know how long such a document is allowed to be.

Both answers concern the read-only `content` attribute of the `anthropic_beta_memory` data source in the Anthropic Terraform provider (public beta). A memory is a text document at a path inside a memory store, and `content` holds its UTF-8 text. When the response uses `view=basic`, `content` is `null`, which explains what Oren saw: his block had `view = "basic"`. Changing it to `full` returns the text. The maximum size of `content` is 100 kB, which is 102,400 bytes.

```hcl
data "anthropic_beta_memory" "glossary" {
  memory_store_id = "memstore_..."
  memory_id       = "mem_..."
  view            = "full"
}
```